A Python script that grades practice essays reaches Claude through Google Cloud. Its maintainer is switching to the Anthropic-run offering and wonders where the project and region arguments should go. The current client, for Claude Models on Google Cloud (Google managed) with the global endpoint, looks like this:

```python
from anthropic import AnthropicVertex

project_id = "MY_PROJECT_ID"
region = "global"

client = AnthropicVertex(project_id=project_id, region=region)
```

For Claude Models on Google Cloud (Anthropic managed), the Python SDK supplies a different class:

```python
from anthropic import AnthropicGoogleCloud

client = AnthropicGoogleCloud()
```

The parentheses are empty because `AnthropicGoogleCloud` takes the project and the workspace ID from environment variables, which must be set beforehand. The identity running the script also needs the IAM role `roles/claude.user`. The script's Messages API calls stay unchanged, apart from model IDs and features that need checking.